# Troubleshooting Update Google-Managed Project Data Controls

The Claude API beta endpoint `POST /v1/organizations/providers/google/projects/{project_number}/data_controls` updates the encryption keys and storage buckets of a Google Cloud project for Claude on Google Cloud's Agent Platform. When it fails with one of its own codes, the code is in `error.details.error_code` of the response body. The general HTTP errors are also possible.

**`external_key_not_found` (400).** The organization has no active External Key with the ID that was sent. The message names the field.

**`external_key_provider_mismatch` (400).** The External Key is held by a key management service that this endpoint does not take. The message gives both the field and the service that the endpoint accepts.

**`gcp_project_not_verified` (400).** The organization has not proved that it owns the Google Cloud project holding the key or bucket. Check the field named in the message.

**`region_not_supported` (400).** A region code in the request is one that the control does not take from this organization. The message points to the field.

**`gcp_project_controlled_by_another_organization` (409).** Updating requires proved ownership of the project, and controls can be on for just one organization at a time. Another organization has them on or recently turned them off. Wait for the period stated in the message.

**`storage_in_use` (409).** The bucket is in use now or was in use recently, so name a different one. In the `buckets` map, `bucket_name` is the Cloud Storage name, and `project_number` is the decimal number, as a string, of the project that holds the bucket.

**Other codes.** HTTP 400 also covers `cmek_not_approved`, `storage_not_approved`, `key_profile_mismatch` and `organization_not_eligible`. `sandbox_egress_restricted` arrives with HTTP 403, and `authorization_check_unavailable` arrives with HTTP 503.